**`config.py` in `mongodb_on_cma`**

`config.py` is one of the modules of the `managed_agents/mongodb_on_cma` package in Anthropic's claude-cookbooks repository, the setup boilerplate for the cookbook "Fraud Review Agent with MongoDB Atlas and Claude Managed Agents". The module contains three kinds of things: tunables, index names, and a check of the MongoDB server version. That version check is named `supports_rank_fusion`. Like the package's other modules, `config.py` is code that the notebook imports rather than teaching code for the reader.